Append-only history means that a Claude API conversation grows only by adding new content at the end, with nothing already sent being edited. It is one of two habits that protect the prompt cache. The other is a steady configuration, meaning the same model, tools and request settings from call to call. Changing the model, the tools or a request setting can restart the cache, and so can editing earlier content. Low latency from caching relies on both habits.